**Should tool descriptions be short?**

*I keep my custom tool descriptions to three or four words, since the JSON schema already says what the inputs are. A colleague says that's backwards for the Claude API. Who's right?*

Your colleague is. In the Claude beta Messages API, a custom tool's `description` is optional, but it should be as detailed as possible. The more information the model has about what the tool is and how to use it, the better it performs.

Overlap with the schema is fine. You can use natural language in the description to reinforce important aspects of the tool's input JSON schema. For a weather tool whose schema requires `city`, the description can say what the tool does and repeat that a city is needed.